# Worked example: a Claude Code worktree session, reopened in VS Code

Priya is talking to Claude Code about a login bug and asks Claude to "work in a worktree". A worktree is a separate git working directory with its own files and branch.

**Entering.** Claude creates the worktree with the `EnterWorktree` tool and moves the session into it. That move makes the session isolated, the same status a session gets when started with `--worktree` but not `--tmux`. From here on, Claude Code blocks the tool calls defined by its file-edit, working-directory and git-redirect checks.

**The transcript follows.** Because Claude Code created this worktree with git, it now records the session under the new working directory, as `/cd` would. Both `/desktop` and `--resume` find the session there. If Claude later exits the worktree, the transcript moves back the same way.

**A blocked edit.** Priya wants a typo fixed in the main checkout's copy of a file. An `Edit` call to that path is blocked, and `Write` or `NotebookEdit` would be too. She can make the change by hand or start an interactive session in the main checkout.

**Coming back in VS Code.** In the Claude Code VS Code extension, a worktree conversation resumes in its worktree when she reopens it, or when the extension reopens it after a window reload. Two conditions apply: Claude Code created the worktree under `.claude/worktrees/`, and the worktree still exists. To see its files in a new VS Code window, she clicks **Open** or **Open worktree** on the worktree banner in the chat panel.